A request to set up a channel through the Claude Tag API (beta, available only to Claude Enterprise organizations) may get a `429` that originates in Slack's own rate limits. The client handles it like every other `429` from this API: it pauses, then sends the request again. The length of the pause, given in seconds, is read from the response's `retry-after` header.